**I connected my apps to Claude. Now what do I type?**

*Asana, Gmail and a few others are linked. Is there special syntax to make Claude use them?*

Plain language works, because Claude considers your connected tools when it responds to a request. Some examples by kind of work:

- Project management (Asana, Linear, Jira): "What are my highest priority tasks due this week?" or "Create a new task for reviewing the Q4 budget proposal."
- Communication (Slack, Gmail): "Find the email thread where we discussed the vendor contract," or ask for a draft reply.
- Documentation (Notion, Google Drive, Confluence): "Search our documentation for our brand voice guidelines."
- Business tools (Stripe, PayPal, HubSpot): "Show me revenue trends for the past quarter" or "List recent transactions over $1,000."

Actions like creating a task depend on the connector and the permissions you granted.